# Decision guide: acting on what the parametric check finds

The design-space-explore skill in Anthropic's Claude for Manufacturing plugin examines a CAD model before it generates design variants. This examination, the parametric check, can turn up two kinds of problem, and the skill tells Claude how to respond to each.

**Does a requested parameter fail to drive geometry?**

A parameter drives geometry when dependent features regenerate after it changes. If a requested one does not:

- Generate nothing for that parameter, and tell the engineer precisely which parameter it is and why it fails.
- Follow the pattern of the skill's sample message, which names the parameters that do work and asks whether to fix the sketch constraint first or to proceed on the working ones.
- Keep the run alive. Produce variants for the driving parameters, and list the others as `requested_not_driving` on the manifest so that `trade-study-report` can say that part of the requested design space went unexplored.

**Does the model have external references?**

An external reference points to geometry in another document, for example an assembly context or a derived part. A parameter change that propagates through such a reference can break it silently. The skill looks for these once per model and records `external_references_present`. If any exist:

- Speak to the engineer before generating. The skill describes this as "a warning, not just a logged flag".
- Name what is referenced, and say that variant generation can break it.
- Leave the decision to the engineer, who can then choose whether to proceed with the risk understood. The outcome being avoided is the discovery of a broken assembly reference after the batch has run.